**Q: I just cloned Anthropic's cwc-workshops repo for the Managed Agents workshop. What am I actually supposed to build in the Deal Desk starter?**

You build the server side of the app. The starter lives in `production-ready-agent/starter`, and its UI, event reducer, agent definitions and provisioning scripts are already finished. What remains are the route handlers in `app/api/`, which are stubbed out with seven TODOs. You fill them in one at a time, and more of the app starts working with each one. Once setup from the root README is done, start the development server like this:

```bash
bun install && bun dev
# open http://localhost:3000
```

Deal Desk is workshop sample code for the Claude Managed Agents API, and the repository states that it is not maintained.